Thirteen tools make up a legal research set offered to Claude for U.S. primary law. Grouped by the verb that starts each name, three search (`search_cases_by_concept`, `search_case_text`, `search_laws_and_rules`), four get (`get_case_details`, `get_case_pdf`, `get_case_passages`, `get_case_summary`) and two find (`find_case_from_reference`, `find_cases_that_cite`). The remaining four are `analyze_legal_question`, `extract_case_references`, `check_case_status` and `verify_quote`. All 13 are named in the Claude marketplace listing for Descrybe Legal Engine, whose Descrybe Connector supplies them.